The triggering accuracy check for Agent Skills asks two things: does the Skill activate for the right queries, and does it stay inactive for unrelated ones? A Skill that fires on every mention of a spreadsheet fails, because it also activates when the user just wants to discuss data with Claude. If evaluation results show trigger accuracy declining, update the Skill's description or its instructions.